`MODE_ENTER` is the message that switches on an orchestration mode (default fan-out to parallel subagents through a tool named Workflow) in Anthropic's Python example for the Claude API. It asks for exhaustive, correct answers over fast ones, workflows sized to the problem, and solo work only on conversational or trivial turns.

```python
MODE_ENTER = (
    "Orchestration mode is on: optimize for the most exhaustive, correct answer rather than "
    "the fastest one. Use the Workflow tool on every substantive task, sized to the problem's "
    "natural decomposition rather than the maximum the tool allows. See the Workflow tool's "
    "description for standing consent, granularity guidance, and quality patterns. Work solo "
    "only on conversational or trivial turns."
)
```